Tomás handles marketing for a bike repair shop. He wants to prepare a spring tune-up email, fix its wording, set it to go out later, and be able to call it off if the workshop fills up. Can he do those steps from a chat with Claude?

Each step has a matching name among the eight campaign tools in the MailerLite plugin for Claude. Preparing the email corresponds to `create_campaign`, and revising it to `update_campaign`. Timing is covered by `schedule_campaign`, and calling it off by `cancel_campaign`.

Four more tools complete the campaign set: `get_campaign`, `list_campaigns`, `get_campaign_subscribers` and `delete_campaign`. Cancelling and deleting therefore appear as distinct tools.

Tomás would connect Claude with MailerLite through "Add to Claude" on the marketplace page. The listing says that the work, including building email and analyzing campaign performance, is done with natural language prompts.